**Q: The User Profiles landing page for Claude Platform mostly links elsewhere. Which link has the code to create a profile, and which one has the code to delete it?**

They're on different pages. User Profiles is the Claude Platform feature that lets requests be attributed to profiles, and its overview at `https://platform.claude.com/docs/en/manage-claude/user-profiles.md` points to these pages:

- `how-user-profiles-work` says who needs profiles.
- `attribute-requests` has each SDK's code for creating a profile and attributing requests to it.
- `manage-profiles` has the update and delete code.

Creation is therefore under `attribute-requests` and deletion is under `manage-profiles`. If you haven't yet confirmed that your integration needs profiles, read `how-user-profiles-work` before either of the code pages.